**Q: I've run out of ideas on a Zoom Video SDK bug and want to ask Zoom for help. What should I pull together first, and where do I send it?**

The Video SDK troubleshooting reference in the Zoom plugin, a partner-built Claude plugin in the anthropics/knowledge-work-plugins repository, gives four steps for getting support:

1. Collect SDK logs.
2. Note the SDK version and platform.
3. Document the steps to reproduce the problem.
4. Contact Zoom Developer Support at https://devsupport.zoom.us/.

For the first step, the reference points to a separate document titled "SDK Logs & Troubleshooting". Its resources also list the Zoom developer forum at https://devforum.zoom.us/ alongside the support site.